**`managed-mcp.json` added during a session**

`managed-mcp.json` is a file that an administrator can add for Claude Code and that affects which MCP servers load. Claude Code 2.1.326 (November 16, 2026) changed what happens when it is added while a session is already running: the file may apply at the next check. That is not a guarantee of full effect, so open sessions must be restarted for the file to apply in full.